**Looking for `withRawResponse()` in PHP**

A developer who wants the underlying HTTP response of a Claude API call might reach for `withRawResponse()`, but the Claude API PHP SDK has no method by that name. Converting an ordinary call means moving its named arguments into one array, keeping the camelCase names as keys, and later calling `parse()` when the normal message is wanted. The accessor that returns the HTTP response is `->raw`.

```php
$params = [
    'model' => 'claude-opus-5-6',
    'maxTokens' => 1024,
    'messages' => [['role' => 'user', 'content' => 'Name three rivers.']],
];

$response = $client->messages->raw->create($params);
$message = $response->parse();
```